A developer who wants Claude to see a shorter conversation does not have to rewrite the message list that their code holds. The application can retain every message exactly as it was, while the trimming takes place inside the Claude API ahead of the prompt's arrival at the model. No step is needed to reconcile the local history with the edited one. This server-side behavior belongs to context editing, which is in beta and requires the header `context-management-2025-06-27`.